**How to connect a policy library to the regulatory-legal plugin**

Anthropic's regulatory-legal plugin, part of the claude-for-legal repository on GitHub, compares every incoming regulatory change against your policy library to find which policies it touches and who owns them. The library is indexed in Part 3 of `/regulatory-legal:cold-start-interview`, which takes 2-3 minutes and supplies `/regulatory-legal:policy-diff` and `/regulatory-legal:gaps`.

1. **Share an existing index if you have one.** The skill has Claude open by asking for a spreadsheet, table of contents or wiki page that maps each policy to its owner. Paste the contents or give a file path, and it is imported so that you don't rebuild it from memory.
2. **Otherwise, answer three questions.** Say where policies live (Drive, SharePoint, Confluence, Notion), whether there is a naming convention or index or just files, and who owns which policy. Ownership is what routes a gap to the right person.
3. **Consider the standalone write-up.** If you uploaded no index, Claude is told to offer a policy-ownership index containing what it just captured, formatted "so a new GC or compliance hire gets the landscape on day one." The interview's materiality step makes a parallel offer when you uploaded no materiality criteria: a rubric of immediate vs. digest vs. FYI, with your examples, so the team reads the same calibration.
4. **Paste items in later as they reach you.** Changes need not arrive through a feed. Something from a legal news service, a newsletter or outside counsel can be pasted in, and the plugin diffs it against your policies and tracks any gaps. No feed subscription is needed for this, and the interview records in the config that manual entry is enabled.